**Prompt cache TTL options for Claude Code**

The time to live (TTL) controls how long a gap in activity Claude Code's prompt cache survives. The API offers two values: a five-minute TTL and a one-hour TTL. The one-hour option keeps the cache warm through longer breaks, and in exchange it charges a higher rate for cache writes.